To receive raw video streams from a Zoom meeting, a Linux bot subscribes through the video controller and its helper, as Step 4 of the Meeting SDK Bot (Linux) guide in the partner-built Zoom plugin shows:

```cpp
meetingService->GetMeetingVideoController()->GetMeetingVideoHelper()->subscribe(videoDelegate)
```

The call gives back an `SDKError`, and the bot detects a failed subscription when that value differs from `SDKERR_SUCCESS`; otherwise the sample logs "[VIDEO] Subscribed to video streams". The single argument, `videoDelegate`, is an `IZoomSDKVideoRawDataDelegate`.